**Error code `-32603` in MCP resource handling**

`-32603` is the JSON-RPC error code that Model Context Protocol (MCP) servers SHOULD return for internal errors while handling resource requests, according to specification version 2026-07-28. Resources are the data items, each identified by a URI, that servers expose to clients. The code has recommended status, in contrast to `-32602` (Invalid Params), which servers MUST send when the requested resource does not exist.